# Side by side: a pause with streaming and a pause without it

Turning streaming off doesn't remove pauses from Resumable Messages, a beta feature of the Claude API (beta header `resumption-2026-10-08`). Both kinds of request can pause, but they report the pause in different places. The table covers a stop at `max_tokens` or the server timeout.

| Question | Non-streamed response | Raw event stream |
| --- | --- | --- |
| Where are the finished blocks? | In `content` | The client builds them from events |
| How is the cut-off block shown? | From its start, in `incomplete_content` | `"incomplete": true` on its `content_block_stop` |
| Is `incomplete_content` filled? | Yes, unless the stop is between blocks or inside `redacted_thinking` | No |
| Where is the token? | `stop_details.resumption.token` | `delta.stop_details.resumption.token` in `message_delta` |

In the non-streamed case, `content` can be an empty list, which means that no block completed before the stop.

In the streamed case, the token comes near the end. The `message_delta` event carries it next to `stop_reason`, and `message_stop` follows:

```sse
event: message_delta
data: {"type": "message_delta", "delta": {"stop_reason": "max_tokens", "stop_sequence": null, "stop_details": {"type": "max_tokens", "resumption": {"type": "available", "token": "Er0BCkYIBxgC..."}}}, "usage": {"output_tokens": 32768}}

event: message_stop
data: {"type": "message_stop"}
```

The SDK's streaming helpers narrow the gap between the two columns: they take the incomplete block out of `content` and put it in `incomplete_content`. A client that parses raw events has to exclude that block from `content` itself.

One rule holds however `incomplete_content` was filled. The field is informational, so a client is free to ignore it on resume, and its items must never be sent back in `messages`.